**Adding a value to a project tag key**

*Q: So we've got a project tag key already, and I'd love to add another value under it from code, then double-check what values it has. Can the Anthropic TypeScript SDK do both?*

A: It can, with the beta `values` sub-resource of `projectTagKeys`. Each method starts with the ID of the key that the values belong to:

```ts
await client.beta.organization.apps.projectTagKeys.values.create(projectTagKeyID, { ...params });
await client.beta.organization.apps.projectTagKeys.values.list(projectTagKeyID, { ...params });
```

The two share one path, /v1/organizations/apps/project_tag_keys/{project_tag_key_id}/values. With `create`, the SDK sends a POST and returns a `BetaProjectTagValue`. With `list`, it sends a GET and returns a `BetaProjectTagValuesPageCursor`.